# How to clear a content-order 400 on a request that delivers a late result

Use these steps when the Claude Messages API rejects an async tool request with `` `tool_result` blocks must come before other content ``. A late result is a `tool_result` block sent for a call that was first answered with `status: "running"`.

1. **Confirm which error you have.** The response is a 400 of type `invalid_request_error`. It comes back before Claude is called, which means the problem lies in the request you built. Most errors of this kind begin with the path of the block or field at fault, in a form such as `messages.2.content.0`, so read that prefix if it is present.

2. **Find the late result in `messages`.** Look for the `tool_result` whose `tool_use_id` matches a call that already has a running result.

3. **Inspect two locations.** Read the blocks above the late result in its own `user` message. Then check whether the message immediately before it is also a `user` message. The place where you find the text or image selects the repair.

4. **Repair a shared message by reordering.** When the text or image is in the same message as the late result, lift that message's `tool_result` blocks above it:

```text
before: user [ text, tool_result (late) ]
after:  user [ tool_result (late), text ]
```

5. **Repair a separate message by moving or deleting.** When the content has a `user` message to itself right before the late result, either place it after the results or drop it:

```text
before:  user [ image ]   user [ tool_result (late) ]
moved:   user [ tool_result (late), image ]
dropped: user [ tool_result (late) ]
```

6. **Send the corrected request.** If both locations held offending content, apply steps 4 and 5 together before you resend.